**Finding Whiteboard auth and scope guidance in the Zoom plugin**

Authentication, scopes and identifier mapping that are specific to Zoom Whiteboard are handled by a dedicated Whiteboard MCP skill in the partner-built Zoom plugin. The plugin's MCP error reference describes the Whiteboard MCP server at `mcp-us.zoom.us/mcp/whiteboard/streamable` as its own surface, distinct from the Zoom Docs MCP server at `mcp.zoom.us/mcp/docs/streamable` and from the Zoom MCP server at `mcp-us.zoom.us/mcp/zoom/streamable`.